Checking the Claude Console sidebar settles which AWS instructions to use for encrypting stored Claude data with one's own key. If it reads **Account managed by AWS**, the organization skips the general AWS KMS page and uses the one for Claude Platform on AWS. Someone with the Admin role does the setup, with a key created in the organization's own AWS KMS. The feature being configured is customer-managed encryption keys (CMEK), which covers certain data at rest.